**We have Anthropic's approval, and no policy of ours demands Human Review. The workspace save still errors about it. Now what?**

Reload the page in the Claude Console and save once more. With Enterprise Frontier Safeguards (EFS, in beta), a workspace save can fail with either of two messages: EFS needs Anthropic Human Review off, or Anthropic doesn't offer Human Review of data in your own storage. In both cases the save changed nothing.

The two causes to rule out first are the ones you named: a missing approval from Anthropic to turn off Anthropic Human Review, and an organization policy that requires it. Since neither applies to you, the reload and second save come next. Should the error return, contact your Anthropic account team.